The status table is the per-round record of a `/claude-api hillclimb` run, the loop that repeatedly changes a Claude app and rescores it on a fixed eval. After every round it is written at the top of `narrative.md` and kept current. Because it lives in a file, the table is on disk even when the run is headless.